The engineering lead at a ferry operator wants to host the server for its timetable agents herself, so she goes looking for a sign-up button. A colleague in another department says that the company may already be approved, but neither of them is sure how to check.

What she is after is self-hosted Claude Managed Agents, and there are two routes in. If her organization doesn't have access, she requests it by contacting the company's Anthropic account team. If she belongs to a Claude Console organization that already has access, she signs in to the Claude Console at https://platform.claude.com and switches to that organization. The switch matters: access goes with the particular Console organization, so her colleague's tip only helps if she is a member of the one that has it.